**Case Note: Klaviyo and Claude's Explore Page**

When Anthropic announced Explore for the Claude apps on December 9, 2026, it cited Klaviyo as a company using the feature. Klaviyo's teams had made more than 7,000 artifacts that year.

An artifact is what a person gets by describing a tool to Claude, a pricing calculator or a dashboard for example. It can use live data, it lets users put questions to Claude from inside it, and it can be installed as an app on Mac or Windows.

Klaviyo's artifacts included:

- dashboards for tracking Black Friday and Cyber Monday metrics
- internal calculators
- playbooks for handling customer escalations

Kyle Jiang, Lead AI Architect, AI Apps & Platform at Klaviyo, described the effect of having a company Explore page, where employees find artifacts that coworkers have shared:

> "Explore has meaningfully helped us search and manage artifacts across the enterprise. Klaviyos can now easily find useful dashboards and custom tools created by other teams and build their own versions instead of starting from scratch."

On Explore, building a version of a coworker's artifact starts with an option called "Make your own." Selecting it produces a private copy, and the user then tells Claude what should change. Anthropic illustrates this with a task tracker: the team that made it can use it unchanged, while another team that needs different stages or approvals adapts a copy. A user who likes one artifact can also view the other things its creator has shared.